**Five rewrites of my "don't overthink" line and still inconsistent**

*I keep rephrasing my system prompt so Claude reasons less under adaptive thinking. Some versions work and some do nothing. What's the magic sentence?*

Change the effort setting before you rewrite again. Effort is the main control over how often and how deeply Claude thinks, with the levels `low`, `medium`, `high`, `xhigh` and `max`. Those levels are calibrated, while prompts are sensitive to exact words, which explains your uneven results.

If you still need prompt guidance and one phrasing has no effect, use a more direct one. On Claude Fable 5.2, Claude Sonnet 5.5 and Claude Haiku 5.5, a prompt doesn't reliably reduce thinking, so lower effort there. Watch answer quality too: asking for less thinking can lower it on tasks that need reasoning.